**The event just before `session.status_idle`**

Stream handlers for Claude Managed Agents (beta) can count on fresh usage totals each time a session stops working. Whether it idles because it reached its spending cap or for any other reason, a snapshot of cumulative usage arrives right before the idle event. A handler that sees `budget_reached` has therefore just received the session's list cost, and a client that wasn't streaming can find the same snapshot in the events list. Its event type is `session.usage`.